Precedent search works without a reranking step in the Claude Cookbook's MongoDB Atlas fraud-review recipe for Claude Managed Agents. With no reranker, the hybrid (vector plus full-text) search keeps the first `k` candidate cases. The Python `_hybrid` handler passes along whatever reranker is available, which may be `None`:

```python
return tool_hybrid_search_similar_frauds(
    coll, inp["transaction_id"], inp.get("k", 5),
    enable_rerank=ENABLE_RERANK, reranker=reranker,
)
```

A real reranker function requires two things together: an existing `ai_client` and a set `ENABLE_RERANK` flag.